`skills/list` and `skills/get` are the two methods that every Model Context Protocol (MCP) server implements when it declares the Skills Extension, `io.modelcontextprotocol/skills`, defined in SEP-2640 (created 2026-04-23). The first enumerates a server's skills and the second returns a single skill's entry by URI. A client issues these calls only after it has seen the server's declaration. A client that predates the extension never issues either call.